**If every control in our Claude Enterprise security center matches the recommended value, does that make us certified or compliant?**

It doesn't. Anthropic states that the security center "is guidance, not a certification or a guarantee of compliance with any law or standard." The page, found in Organization settings and in beta for Claude Enterprise as of November 5, 2026, compares an organization's Claude security settings with Anthropic's configuration best practices. Matching those recommended values shows agreement with Anthropic's guidance. It does not certify the organization, and it does not guarantee compliance with any law or standard.